**Won't an LLM judge fail any answer that doesn't match the reference wording?**

I've always assumed automated grading punishes longer or paraphrased answers.

**Answer:** That wasn't the pattern in the recorded run of the Claude Cookbook's "Retrieval augmented generation" guide (July 2, 2024), where Claude 3.5 Sonnet judged answers written by Claude 3 Haiku. The judge prompt tells the model to grade on substance, ignore small wording differences, and fail answers that omit critical information or contradict the reference.

Claude 3.5 Sonnet passed answers that were phrased differently or added non-contradictory detail, such as extra specifics about Voyage AI's models. It failed an answer about creating multiple test cases in the Anthropic Evaluation tool, because that answer offered general testing best practices and left out the reference's concrete steps: clicking 'Add Test Case' and filling in the prompt's variables.